The team behind a language-tutoring chat app wants to regrade last month's student essays in bulk. To save effort, a developer reuses the helper that builds parameters for live chat, which turns on streaming and sets a few other options. Before submitting, he needs to know which of those settings have to go.

Claude's Message Batches API processes Messages API requests asynchronously at half price and supports most Messages features, but a request inside a batch has these restrictions:

- It can't set `stream`.
- It can't set `speed`.
- It can't set `fallbacks`.
- It can't set `max_tokens: 0`.
- It can't use async tools, meaning the wait tool or `status` on a `tool_result`.

He should strip these from the essay requests and, in the Python SDK, build each one with `MessageCreateParamsNonStreaming` and a nonzero limit such as `max_tokens=16000`.